**Q: What's actually bundled in the AppScreens plugin for Claude?**

One connector and six skills. The connector is named Appscreens, and it connects to api.appscreens.com. The six skills are:

- app-release-prep, for preparing an App Store or Google Play release
- appscreens, for producing editable store screenshots
- screenshot-ab-test, for A/B tests and campaign pages
- screenshot-audit, for reviewing an app's store screenshots
- screenshot-inspiration, for comparing published screenshots and writing a design brief
- screenshot-reference-match, for rebuilding a reference as editable AppScreens layers

One of the skills, appscreens, shares its name with the Appscreens connector apart from capitalization, but the plugin's Claude marketplace listing shows them as separate items.